`logit_bias`, `seed`, `frequency_penalty`, `presence_penalty`, `logprobs` and `top_logprobs` are OpenAI request fields that Claude's OpenAI SDK compatibility layer ignores, so code depending on them sees no effect. A second group is ignored in the same way: `prediction`, `metadata`, `store`, `user`, `service_tier`, `audio` and `modalities`. Sending any of these fields to the Claude API through the layer changes nothing about the request's outcome.